Claude Platform on AWS serves the beta Download Skill Version Content endpoint at `aws-external-anthropic.$AWS_REGION.api.aws`. The curl call is signed with AWS SigV4 through `--aws-sigv4`, supplies the access key pair with `--user`, and adds headers for the session token and the workspace ID. It returns the skill version's content as a zip archive.

```bash
curl https://aws-external-anthropic.$AWS_REGION.api.aws/v1/skills/$SKILL_ID/versions/$VERSION/content \
    -H 'anthropic-version: 2026-10-21' \
    --aws-sigv4 "aws:amz:$AWS_REGION:aws-external-anthropic" \
    --user "$AWS_ACCESS_KEY_ID:$AWS_SECRET_ACCESS_KEY" \
    -H "x-amz-security-token: $AWS_SESSION_TOKEN" \
    -H "anthropic-workspace-id: $ANTHROPIC_AWS_WORKSPACE_ID"
```